**Which tool type should a desktop-automation agent declare when it moves from Claude Fable 5 to Claude Fable 5.2? We deploy on the Claude API and Microsoft Foundry.**

Declare the computer use toolset, `computer_toolset_20260801`. Claude Fable 5 accepts the older `computer_20251124` tool together with its beta header, but Claude Fable 5.2 answers a `tools` entry of that type with a 400 error on every platform except Amazon Bedrock. Both of your platforms fall under that rule, so replace the entry in both deployments when you change the model ID from `claude-fable-5` to `claude-fable-5-2`.